# Worked Example: An Avatar Holding a Product with Nano Banana 2

This example follows the QuickDesign skill's guidance (plugin `quickdesign`, repository anthropics/claude-plugins-community) for combining one avatar photo with two product photos.

```bash
quickdesign image generate \
  --model nano-banana-2 \
  --reference-image avatar.jpg \
  --reference-image product-side.jpg \
  --reference-image product-top.jpg \
  --aspect-ratio 9:16 --resolution 2K \
  -p "@Image1 holds a product matching @Image2 exactly. Replicate the stitching / lacing / sole color visible in @Image3. ..." \
  -o ./edit.png --wait
```

**References.** Flag order sets the labels, so `avatar.jpg` becomes `@Image1` (identity), `product-side.jpg` becomes `@Image2` (product hero) and `product-top.jpg` becomes `@Image3` (product detail). Up to about 5 references are well supported.

**Format.** The ratio `9:16` is one of four offered, with `1:1`, `16:9` and `4:5`, and it should match the downstream video. The default resolution `2K` carries a 3× multiplier in the formula `2 (base) × multiplier × num`; `0.5K`, `1K` and `4K` carry 1.5×, 2× and 4×.

**Prompt.** The skill's compact template fills out the `-p` text. It makes `@Image1` the subject, with face, hair and outfit details kept identical. It makes `@Image2`, plus `@Image3` if supplied, the product, matched exactly in textures, colors, stitching and brand text, with the instruction "Do not invent details." Scene, pose and lighting follow, and a final clause closes it:

```
ANATOMY GUARD: exactly five fingers per hand, no extra digits, two normal feet,
hands and wrists clearly connected to forearms.
```

**Visible text.** If the product carries lettering, the skill warns that Nano Banana 2 routinely drops engravings, smears labels and substitutes similar-but-wrong logo glyphs. The prompt should name the text itself instead of saying "preserve branding", as in `"preserve the engraved 'OTTA 925' wordmark on the silver clasp exactly as in @Image2"`.